**Code review: a Python continue request for a Claude API message thread**

The change under review adopts message threads (beta), in which the server stores a conversation so that later requests send only what is new. Turn 1 is correct:

```python
first = client.beta.messages.create(
    model="claude-opus-5-6",
    max_tokens=1024,
    system="You are a travel assistant.",
    messages=history,
    thread={"type": "create"},
    betas=["message-threads-2026-08-12"],
)
```

Every later turn was submitted as:

```python
reply = client.beta.messages.create(
    model="claude-opus-5-6",
    max_tokens=2048,
    messages=history + [new_message],
    thread={"type": "continue", "previous_message_id": first.id},
    betas=["message-threads-2026-08-12"],
)
```

**Good.** The model and `betas` are repeated, and `system` is omitted, as a continue request requires. Moving `max_tokens` from 1024 to 2048 is fine. It is a free field, like `stop_sequences`, `stream`, `metadata`, and `service_tier`, all of which may vary per turn.

**Blocking: `history` is resent.** The API performs no check of incoming messages against stored ones. Old messages could be duplicated in the conversation, or the call could fail. Slicing the list so that it starts at Claude's previous response would not help, because a continue request beginning with that response returns an error. Send the new items alone, typically starting with a `user` message that holds the next question or the `tool_result` blocks for the last `tool_use`.

**Blocking: `first.id` is reused.** It is right for turn 2 only. Each response `id` supports one continuation, so track the most recent response.

Suggested fix, with `latest = first` set after turn 1:

```python
latest = client.beta.messages.create(
    model="claude-opus-5-6",
    max_tokens=2048,
    messages=[new_message],
    thread={"type": "continue", "previous_message_id": latest.id},
    betas=["message-threads-2026-08-12"],
)
```

**Note.** If the product later lets users edit an old message, that needs a new create request, since threads only grow at the end.